**How Anthropic gets an EKS cluster's signing keys**

A developer at a freight-tracking company is letting EKS pods call the Claude API using their cluster-signed tokens. He assumes he must export the cluster's public keys and upload them somewhere.

That export isn't needed. In Workload Identity Federation, the cluster is registered as a federation issuer, the record that names who signs the tokens. EKS issuers publish their keys on a public JWKS (JSON Web Key Set) endpoint, so the issuer should use discovery mode:

```json
{
  "name": "prod-eks-uswest2",
  "issuer_url": "https://oidc.eks.us-west-2.amazonaws.com/id/6FA42E7BFDE8549CB...",
  "jwks": { "type": "discovery" }
}
```

The `jwks` object holds only `"type": "discovery"`. He replaces the example `issuer_url` with his own cluster's OIDC issuer URL, then enters these values in the Claude Console's **Connect workload** wizard or sends them to the Admin API.